When a developer opens a pull request or asks for a review, the cost of that review doesn't land on the developer. The organization pays, and it pays from usage credits according to the tokens used, apart from the plan's included usage. This is how billing works for Claude Code Review, the pull request review feature of Claude Code.